**Q: Our primary owner is about to create an Admin API key for my Claude Enterprise budgeting job. A colleague says analytics and spend limits each need their own key. True?**

No, a single Enterprise Admin API key can serve both, provided it holds the scopes of every API the job calls. The primary owner creates the key in claude.ai and selects the scopes at that point, so hand over the full list beforehand:

- `read:analytics` for the cost endpoint of the Usage and Cost Analytics API
- `read:spend_limits` for `GET` endpoints of the Spend Limits API
- `write:spend_limits` for its `POST` and `DELETE` endpoints

A job that only reads costs and caps needs the first two. Add the third if it also sets caps or resolves increase requests.